**Two IDs came back in one Claude API response, `srvtoolu_01ABC123` and `toolu_01XYZ789`. Which one do I reply to?**

Reply only to `toolu_01XYZ789`. The `srvtoolu_...` ID belongs to a `server_tool_use` block, which is Claude's call to the tool search tool. That search runs on Anthropic's servers, so never return a `tool_result` for it. If you do, the API rejects the request.

The other ID belongs to a `tool_use` block, Claude's call to a tool it discovered, such as `get_weather`. That one is yours: run it and send back a `tool_result` in a user message exactly as in standard tool use. Pass the assistant's content back unchanged alongside it. Tool search is available on Claude 4.5 and later models.